A new breakout in Anthropic's Agent SDK workshop (repository anthropics/agent-sdk-workshop) doesn't have to be built from an empty folder. Breakouts live in `02-breakouts/`, and the first step toward adding one is to copy a ready-made starter directory into that location and give the copy its own name. The directory to copy is `extend/_template`, as in this command, which names the new breakout `my-agent`:

```bash
cp -r extend/_template 02-breakouts/my-agent
```